`CLIENT_ASSERTION_FILE` is the environment variable that names the file holding your client assertion in the Python refresh code for Linked billing (Claude Platform OAuth, beta). The assertion is a JWT from your identity provider that authenticates your app, and it is read from the file again for every refresh:

```python
import os
from pathlib import Path


def client_assertion() -> str:
    return Path(os.environ["CLIENT_ASSERTION_FILE"]).read_text().strip()
```

Two more rules govern the same call. The request has no `scope` parameter, and the new expiry times are `expires_in` and `refresh_token_expires_in` added to the time the refresh was sent.